**Rejected requests from a schema nobody on the team wrote**

A music-licensing assistant on Claude Sonnet 5.6 takes some tool definitions from an MCP server and others from Pydantic models, and marks them `strict: true` so that tool inputs are held to their schemas. Requests return a 400, although the team's hand-written schemas look clean.

On Claude Opus 5.6 and Claude Sonnet 5.6, a structured outputs schema keyword that isn't part of JSON Schema returns a 400. OpenAPI's `nullable` and a custom `x-order` are examples. Such keywords can arrive indirectly, from Pydantic's `json_schema_extra`, Zod's `.meta()` or an MCP server's schema.

The SDKs leave these keywords in strict tools and raw schemas, so the team has to inspect the final schema and remove them. Where `nullable` appears on a plain string field, `"type": ["string", "null"]` takes its place.